**Trying MCP resource subscriptions locally in both eras**

If you want to trigger a resource-update notification by hand and watch it reach the MCP Inspector, call the `update_resource` tool, which comes with the legacy-era test config `test-servers/configs/subscriptions-legacy-http.json`. For the modern era, meaning MCP revision 2026-07-28, the counterpart is `test-servers/configs/subscriptions-modern-http.json`. Both run on the composable test servers shipped in the Inspector repository, launched from its root after building:

```bash
node test-servers/build/server-composable.js --config test-servers/configs/subscriptions-modern-http.json
```

Use the address the server prints, since it binds the next free port when the configured one is taken.